A screenwriting tool drafts whole episodes through a long chain of outlining, writing, and revising steps. To force a format, its developer ends each request with a half-written reply, such as "INT. KITCHEN", for Claude to continue. She now wants a stronger model for this extended work.

Claude Opus 4.6 launched on February 5, 2026 as Anthropic's most intelligent model at that time for complex agentic tasks and long-horizon work, which describes a multi-step drafting pipeline well. One part of her code has to change first. Writing the start of Claude's reply is called prefilling the assistant message, and Claude Opus 4.6 does not support it. She should take the partial assistant message out of her requests before switching.

For Claude Opus 4.6, Anthropic also recommended adaptive thinking, set with `thinking: {type: "adaptive"}`.